**No advance notice before tool results are cleared**

An agent that ran on Claude Opus 5.5 was told ahead of time that tool results were about to be cleared, as were other Claude 5.5 and earlier models. On Claude Opus 5.6 that notice is gone. Test whether your agent still saves important results early enough; the memory tool is one way it can. When it doesn't, put the tools producing those results into the `exclude_tools` option. The feature doing the clearing is context editing, currently in beta.